**How Claude Code decides an installed plugin has an update**

A Team or Enterprise organization can push new plugin code, have auto-update on for its marketplace under Claude Code managed settings, and still miss a required release step. To judge whether an installed plugin has an update, Claude Code compares a value that the plugin may declare about itself. Whenever that value is set, it has to go up with each release. The value is `version`, in the plugin's `plugin.json`.